**PDF token count in the Claude API**

A PDF's token count in the Claude API is driven by two quantities: the total text extracted from the document and the number of pages. Every page carries a text token cost and an image token cost, since pages are provided both as extracted text and as images. The text part typically runs 1,500–3,000 tokens per page, varying with how dense the content is.